The Node/TypeScript MCP Server Implementation Guide, part of the mcp-builder skill in Anthropic's `anthropics/skills` repository, gives best practices and examples for implementing MCP (Model Context Protocol) servers with the MCP TypeScript SDK. Its topics are project structure, server setup, tool registration patterns, input validation with Zod, error handling and complete working examples. The guide is written for v1 of the SDK and applies only to projects already on that version; new servers are pointed to the v2 guide.